**Clearing thinking from context in Go**

Clearing thinking as part of context management became possible for Go callers on 2025-10-29, with release 1.16.0 of `anthropic-sdk-go`. That option built on the context management features the Anthropic Go SDK had gained in release 1.13.0 on 2025-09-29. Between the two, release 1.15.0 of 2025-10-28 brought a separate capability, support for agent skills.